**Q: I've automated the Admin API for years and expected my scripts to carry over to Claude Platform on AWS unchanged. How much of it survives?**

Only part of it does. Claude Platform on AWS exposes four groups of Admin API routes:

- workspaces (`/v1/organizations/workspaces`)
- external keys (`/v1/organizations/external_keys`)
- telemetry destinations (`/v1/organizations/telemetry_destinations`)
- the Usage and Cost Analytics API (`/v1/organizations/analytics/usage` and `/v1/organizations/analytics/cost`)

Any script that calls an Admin API route outside those four groups won't work there, because the route isn't available. For workspaces, you also have two alternatives to scripting. The AWS Console lets you create, update or archive a workspace. The Claude Console supports the same three operations, provided you hold the Admin role.